A Bedrock developer building a browsing or desktop agent finds two Sonnet options, while a developer on any other supporting platform finds three. The shared pair, 5 and 5.5, runs with the beta browser and computer use toolsets of the Python and TypeScript SDKs everywhere they are offered. The Claude API, Claude Platform on AWS, both Google Cloud offerings and both Microsoft Foundry hostings add the version that Amazon Bedrock lacks, Claude Sonnet 5.6.